**Q: We spotted an over-permissioned session in Claude Managed Agents and don't want to throw away its progress. Will editing the agent fix it?**

Editing the agent won't, because an agent update reaches only new sessions. To tighten a session that already exists in Claude Managed Agents (beta), update the tools on the session itself. Two conditions apply. First, the session has to be `idle` when you make the update. Second, the update overwrites the whole `tools` array (`Tools` in the C# and Go SDKs) rather than merging with it. If you want to drop `bash` while keeping `read`, `write` and a custom tool, send a full array that still contains the toolset entry with those built-in tools enabled and the custom tool's entry.